`Zones` is the required header line that lists a plant's areas in the floor layout contract of Anthropic's claude-for-manufacturing plugin. Each area is written as `Name (x,y,w,h)`, and areas are separated by `;`. An irregular zone may add optional outline points after its box, in the form `Name (x,y,w,h) [x1,y1 x2,y2 ...]`. The Fairview example has four zones:

```
- **Zones:** Cell A (0.03,0.06,0.44,0.40); Cell B (0.53,0.06,0.44,0.40); Cell C (0.03,0.54,0.44,0.40); Cell D (0.53,0.54,0.44,0.40)
```